**What should a build pipeline authenticate with?**

*I've run pipelines for years, and my plan was to print the access token from my `ant` CLI login, store it as a pipeline secret, and let the nightly job call the Claude API with it. Is that the intended approach?*

It isn't. For calls to the Claude API from CI (continuous integration, the automated jobs that build and test your code), use Workload Identity Federation rather than `ant auth login` credentials. Reusing the login is how you authenticate `curl` or another HTTP client with your own CLI credentials: `ant auth print-credentials --access-token` supplies a bearer token for the `Authorization` header. Your nightly job runs in CI, so set it up with Workload Identity Federation.